`claude-opus-5-6` and `claude-haiku-4-5` are examples of aliases, the model IDs that Anthropic recommends sending in Claude API requests wherever one is available. All 18 current recommended Claude models have an alias. A second identifier, a full ID ending in a date, is listed for Claude Haiku 4.5 alone: `claude-haiku-4-5-20251001`. IDs must match a listed value exactly, since a guessed or constructed one causes an API error. The Python SDK call below passes an alias to the Models API.

```python
m = client.models.retrieve("claude-opus-5-6")
m.display_name
```